# Lab: list Safety Cases in Python and label the closed ones

In this lab you call the Safety Cases API (beta, part of Anthropic's Compliance API) with the Python SDK. Safety Cases are the items Anthropic sends your organization to investigate and respond to. The code uses a Console Admin API key in `ANTHROPIC_ADMIN_KEY`. On Claude Platform on AWS or Claude Models on Google Cloud (Anthropic managed), use your own credentials and base URL.

**Step 1. List.**

```python
import os
import anthropic

client = anthropic.Anthropic(api_key=os.environ["ANTHROPIC_ADMIN_KEY"])

cases = client.beta.compliance.review.cases.list(
    updated_at_gte="2026-11-23T18:15:34Z",
    order_by="updated_at",
    order="asc",
    limit=100,
)

for case in cases:
    print(case.id, case.status.type, case.updated_at)
```

The loop fetches further pages as needed, so `limit=100` is the page size and more than 100 lines can print.

**Step 2. Know what the loop spares you.** Over raw HTTP, a list response holds `data` and `next_page`. You send `next_page` as `page` until it comes back `null`. A short or empty page isn't the end while `next_page` is set.

**Step 3. Label closures.** A closed Safety Case has `status.type` equal to `closed`, and `status.reason.type` gives the cause. This helper takes that string:

```python
REASONS = {
    "responded": "Anthropic has our response",
    "window_ended": "No valid response within 7 calendar days of created_at",
    "ended_by_anthropic": "Anthropic ended it before the window ran out",
}

def label(reason_type):
    return REASONS.get(reason_type, f"Closed: {reason_type}")
```

**Check your work.** Call `label` with a string that isn't in the table. It should return text without raising an error, because Anthropic can add close reasons. The same tolerance is needed for new fields, `policy_categories` values, `enforcement_action` types, and kinds of Safety Notice (Anthropic's messages about your Safety Cases or organization).